A data engineer at an agricultural cooperative is drafting a rollout note. Agronomists will use the company's Databricks data from Claude, some in the browser and some in the desktop app, and the first question in his inbox is how people will log in.

For Claude.ai and Claude Desktop, authentication with the Databricks connectors is handled via OAuth, so his note can name the same method for both groups. The setup involves three connectors (the Functions Server, the AI Search Server, and the Genie Agent Server), and after an organization owner adds them, each agronomist connects each one. A person who signs in with their own Databricks account gives Claude access only to the data and functions that account has permission to use in Unity Catalog. Technical details of the connectors are in Databricks's MCP Server Documentation.